**One list of roles is not enough**

Ingrid is writing a strictly typed client for her company's provisioning service. She defined a single list of allowed roles and planned to reuse it both for sending invitations and for parsing the replies.

The Claude API's Create Invite endpoint, `POST /v1/organizations/invites`, calls for two lists. The request's `role` has five possible values: `billing`, `claude_code_user`, `developer`, `managed` and `user`, with the accepted ones depending on the organization type.

The `role` field of the returned `OrganizationInvite` object has a wider type called `OrganizationRole`. It has nine values: `admin`, `billing`, `claude_code_user`, `developer`, `managed`, `membership_admin`, `owner`, `primary_owner` and `user`.

Four of these, `admin`, `membership_admin`, `owner` and `primary_owner`, are not among the values that a create request can carry. Ingrid defines a five-value type for requests and a nine-value type for responses, so her parser covers everything the field allows.